# Pre-review entries in the MCP SEP review queue

A pre-review entry in the Model Context Protocol (MCP) SEP review queue requests early feedback on a proposal that is not yet complete. The entry can link to an early proposal anywhere, such as a working group repository or an extension repository. At this stage, the proposal does not need a SEP number, and it does not need the approval of its sponsoring group yet.